A security engineer's Claude Code plugin has one check that matters more than the rest, and another that only makes sense when the plugin is loaded.

In `claude plugin eval` (Claude Code v2.1.269 or later), each file under a case's `graders/` directory is one pass/fail check, named by its filename without `.md`. Its frontmatter takes `type` (required), `weight`, `arm`, and the options for its type. `weight` is the relative weight in the run's score: default `1`, any positive number.

```markdown
---
type: llm
weight: 3
---
The reply identifies the SQL injection risk.
```

Saved as `graders/finds-injection.md`, this grader is named `finds-injection`.

`arm` is unset by default. In a two-arm run, which compares the plugin with a no-plugin baseline, `arm: with-only` excludes the grader from scoring. `arm: both` forces a grader that Claude Code would otherwise exclude to be scored in both arms.